**How the Claude Tag API relates to removal in claude.ai**

The Claude Tag API's delete request for a Slack channel makes the same removal that an organization owner makes in claude.ai, so it deletes the channel's settings, sessions, and memory from Claude Tag either way. The API is in beta, and its beta header is `experimental-claude-tag-2026-10-21`. Availability is limited to Claude Enterprise organizations. A removal can't be undone.